It's mid-afternoon, and Chen has half-finished edits and a few new files scattered through his repository. He wants to check the project for vulnerabilities now and get ready-made fixes afterward, but he isn't prepared to commit his work in progress.

With the Claude Security plugin for Claude Code, anyone who wants patches later should start the scan from a clean working tree, meaning no uncommitted changes and no untracked files. There are two ways to get there: commit all changes and untracked files, or stash them. Chen stashes from his shell:

```bash
git stash -u
```

He leaves the work stashed until the scan ends. In the meantime he starts Claude Code in the repository, runs `/claude-security`, and picks **Scan codebase**. Once the report exists, **Suggest patches** in the same menu turns his chosen findings into patches.